**Charts, pages, views: does the Day AI Connector for Claude have tools for any of those?**

All three are covered. For pages, the Day AI Connector for Claude includes `create_page` and `update_page`. For views there is `create_view`, and for charts there is `create_chart`. Of these three kinds of item, pages are the one with both a create tool and an update tool in the list. Day AI is an AI-Native CRM in the Claude marketplace on claude.com, whose listing says it transforms emails, chats and meetings into richly-structured CRM data.